One JSON object on each line is an available format for the results of verifying Anthropic's Access Transparency transparency log (beta), and its content matches the default report. Both give the origin, the verified checkpoint's tree size and root hash, the starting tree size of the append-only check, and how many events ended as Verified, Pending, Not logged or Failed. An event counts toward the first of those when the signed log commits, at that event's index, a leaf rebuilt from what was served. Request this format by passing `--json` to `axt-verify`.